Code that enables a workload identity federation rule for a workspace through the Claude API's Add Federation Rule Workspace endpoint should not expect the workspace's display name in the reply. The enable response identifies the workspace by `workspace_id` and leaves the name null; only listing fills it in. The nullable field in question is `workspace_name` on the `FederationRuleWorkspace` object.